**Memo to a purchasing committee: what approving Claude Mythos 5 involves**

To: Purchasing committee
From: Security engineering

We are asking to add Claude Mythos 5 to our approved models for defensive cybersecurity work. Five points bear on the decision.

*Eligibility comes before any purchase.* Anthropic makes Claude Mythos 5 available only to organizations that it has verified through one of its verification programs. The Cyber Verification Program is one such program. Our first step is an application to the program that covers our use case.

*The product is Claude Fable 5 under another name.* Claude Mythos 5 is the same model as Claude Fable 5, with matching specifications and matching prices. What sets it apart is the audience, namely verified organizations doing defensive cybersecurity work.

*We can choose among five platforms.* Once verified, we can reach Claude Mythos 5 through the Claude API, Amazon Bedrock, Microsoft Foundry, or either form of Claude Models on Google Cloud (Google managed or Anthropic managed).

*It is the most expensive model in our comparison.* Base prices per million tokens, input then output, are:

| Model | Price |
| :--- | :--- |
| Claude Mythos 5 | $10 / $50 |
| Claude Fable 5.2 | $8 / $40 |
| Claude Opus 5.6 | $4 / $20 |
| Claude Sonnet 5.6 | $2 / $10 |
| Claude Haiku 5.5 | From $0.10 / $0.50 |

The higher price does not buy larger limits, because each of the five has a 1M-token context window and a 128K-token maximum output.

*The availability commitment has a floor.* The model's status reads "Active (verification required)". It was released on June 9, 2026, and Anthropic will not retire it before June 9, 2027. That date is the earliest possible retirement rather than a scheduled one.